A site reliability engineer at a video game studio notices that the machine compiling the game can also talk to the live player database. If that machine were taken over, little would stand in the way.

Anthropic addresses this case in "Preparing your security program for AI-accelerated offense" with the advice to isolate services by identity. A compromised build server should not be able to query production databases, and a compromised laptop should not be able to reach build infrastructure.

Enforcement belongs at the receiving end. Every workload carries its own cryptographic identity, and each service accepts connections only from the specific callers that its policy names. For the studio, the database's policy would leave the build server off its list of callers. Network segmentation, the division of a network into separate zones, can still reduce blast radius and noise, but Anthropic treats it as a backstop.